**Confirming in code that Claude can be reached**

Developers who want to know whether their connection to Anthropic's API works can find out programmatically. They need a valid API key, so creating one comes first. With the key in hand, they send a test request, and afterward they check whether that request was successful. Those three actions in that order (create a key, send a test request, verify success) make up the way to check connectivity to the Claude API.